**Adding rules while Claude Code stays a coding assistant**

If Claude Code's default identity still suits the task, there is no need to rewrite its tool guidance, safety instructions, or coding conventions. Leave them in place and supply only the difference, such as a required output format, background about a domain for a non-interactive `-p` script, or an instruction that applies to a single invocation. An append flag does this: `--append-system-prompt` for inline text, or `--append-system-prompt-file` for text stored in a file.

```bash
claude --append-system-prompt-file ./style-rules.txt
```